**What name do I search for in my tracing tool after hitting Send test in the Claude Console? And if it breaks, do I get told why?**

Search for `anthropic.test`. That is the name of the test span that goes out when you click **Send test** on the page of an OpenTelemetry destination, the configuration that links the Claude API to your observability platform's endpoint.

The Console does report the outcome. After the click, it shows a message with one of two results: the destination received the test span, or an explanation of how the delivery failed. After a success message, look in your observability platform and check that `anthropic.test` arrived there.